"Export everything" crashes partway through on a theatre's rehearsal-notes app. The log shows a 400 error on one file, even though that file had just appeared in the list for the Claude agent's run.

Being listed and being downloadable are separate things in Claude Managed Agents (beta). Each file listed for a session, which is a single run of the agent, has a `Downloadable` field. When the field is false, a download attempt fails with a 400. A loop written with the Anthropic Go SDK skips those files up front:

```go
for files.Next() {
    f := files.Current()
    if !f.Downloadable {
        continue
    }
    resp, err := client.Files.Download(ctx, f.ID, anthropic.FileDownloadParams{})
    if err != nil {
        panic(err)
    }
    resp.Body.Close() // read the body before closing it
}
```

Here `files` is the iterator returned by `client.Beta.Files.ListAutoPaging` with `ScopeID` set to the session ID.